Prompt caching on Claude Platform, which lets the API resume from a stored prompt prefix to reduce cost and processing time, can be used with requests sent through the Message Batches API. Cache hits in a batch carry no guarantee. Anthropic provides them on a best-effort basis because batch requests are asynchronous: the platform can process them concurrently and in any order. A developer should therefore not assume that every batched request sharing a prefix will read that prefix from the cache.